**User messages in Claude Managed Agents have a `content` array. What text should go in `content` when I send the event that halts a running session?**

None. The event type is `user.interrupt`, and it consists of `type` alone, with no `content` or any other field. It goes to the same events endpoint as `user.message`, inside the `events` array:

```bash
HEADERS=(
  -H "Content-Type: application/json"
  -H "x-api-key: $ANTHROPIC_API_KEY"
  -H "anthropic-version: 2026-10-21"
  -H "anthropic-beta: managed-agents-2026-04-01"
)

curl -X POST https://api.anthropic.com/v1/sessions/$SESSION_ID/events \
  "${HEADERS[@]}" \
  -d '{"events": [{"type": "user.interrupt"}]}'
```

The session to interrupt is identified by `$SESSION_ID` in the URL, so the body does not name it. The request carries the `managed-agents-2026-04-01` beta header like other session calls.